An IT administrator at a logistics company wants to line up project activity with the teams whose spending caps he manages. His export has no team column, and he suspects a permissions problem.

The cause is the request. In the Claude API's Get Project Usage endpoint (`GET /v1/organizations/analytics/projects`, Claude Enterprise plan, `read:analytics` scope), the `rbac_group_id` field appears only when the request groups by that dimension:

```bash
curl -g "https://api.anthropic.com/v1/organizations/analytics/projects?group_by[]=rbac_group_id" \
    -H 'anthropic-version: 2026-10-21' \
    -H "Authorization: Bearer $ANTHROPIC_API_KEY"
```

The value is a tagged RBAC (role-based access control) group identifier of the form `rbac_group_...`, spelled the same way as in the spend-limits API, so he can match the two. A user counts toward every group they held at any point during each covered UTC day, so grouped rows can sum above organization totals.